`BetaDeletedTelemetryDestinationWorkspace` is the object that the Claude API's beta Remove a Telemetry Destination Workspace endpoint returns. It confirms that a workspace was removed from a telemetry destination's list. The 200 response carries `telemetry_destination_id`, `workspace_id` and a `type` of `"telemetry_destination_workspace_deleted"`:

```json
{
  "telemetry_destination_id": "telemetry_destination_id",
  "type": "telemetry_destination_workspace_deleted",
  "workspace_id": "workspace_id"
}
```